The verifier keys endpoint returns, in-band, the public keys that sign checkpoints for an organization's Access Transparency transparency log, which is in beta and read through Anthropic's Compliance API. A checkpoint is the short signed document stating the log's origin, size and root hash. What proves that a checkpoint came from Anthropic's log is a signature made by a key that appears on Anthropic's list of published key fingerprints.